A small language-learning startup tracks its production key's Claude usage together with the experiments staff run by hand in the Claude Console. The developer's filter lists the key, and the hand-run experiments never appear in the total.

Requests from the Claude Console involve no API key, so the Usage and Cost Analytics API (beta) records them with `api_key_id: null`. A filter naming only key IDs skips them. Adding an empty entry, `api_key_ids[]=`, brings keyless usage into the filter. Because one filter's values combine with OR, this query string matches the production key or no key:

```text
api_key_ids[]=apikey_01Rj2N8SVvo6BePZj99NhmiT&api_key_ids[]=
```

The empty entry covers usage with no API key in general, so requests made with a Workload Identity Federation token are included too. The `api_key_id` dimension applies only to Claude Console organizations.